Switching to a cheaper model topped the savings list for a comic-book metadata service, so a reviewer cannot see why it appears last among the numbered patches. She suspects a sorting bug.

Nothing is broken, because a Claude API cost-optimization report holds two orderings on purpose. The shortlist table is ranked by savings ceiling, showing where the most money could be saved. The proposed diffs are numbered in application order: free wins, then effort and budgets, then model. Free wins such as prompt caching lower cost without lowering output quality, so they go first. Tradeoffs exchange cost for intelligence and go last.

To keep the table from being read as the diff sequence, the author captions it exactly:

```
ranked by savings ceiling, not application order
```